A travel-booking assistant is waiting for a staff member to approve a fare when the customer types another question. The developer has been queuing such messages until the approval clears.

In a Claude Managed Agents session created with `async_tools={"type": "enabled"}`, which lets the agent keep working while tool calls run, that queue is unnecessary. A `user.message` is accepted while the session is idle at `requires_action`, and a `system.message` can follow it in the same request. Except after some stops, the message neither answers nor cancels the open call, so the fare approval still needs its own reply. The agent might respond before or after the open calls end.

Some requests still return a 400 at `requires_action`: a `user.define_outcome`, for example, or a `user.message` combined with a `user.interrupt` in one request. A `user.message` sent at the session's budget gets a 400 as well.